Storage time stays off the user's clock only if the reply has already been sent. With Inference hooks enforcement in a Claude Enterprise organization, each governed request waits for the organization's server to return a verdict. An endpoint that exists only to archive transcripts knows its answer in advance, so it has no reason to hold that answer while writing to disk. It sends `{"action": "allow"}` immediately and persists the received frame afterward, which is the intended sequence for an always-allow server.